Marcus runs a code reviewer with its own instructions and a limited set of tools. He starts it in Claude Code with `--agent`, sends it to the background, and returns to it later. His worry is that the revived session will forget its role and use tools he excluded.

Claude Code v2.1.216 addressed this for backgrounded `--agent` sessions, which are listed in agent view, the research-preview screen opened with `claude agents`. Resuming or restarting one began restoring the agent's system prompt and tool restrictions. Claude Code searched the session's own directory for the agent first, when that workspace is trusted. Marcus should watch for one exception: if the agent no longer exists, the session continues with the default tools and system prompt. From v2.1.216 it opened with a visible warning in that case, instead of silently reverting to the default agent.